A release manager launches half a dozen unattended Claude Code jobs from her shell each morning. She keeps a sticky note matching session IDs to tasks, because she wants labels of her own choosing when she scans the list.

The `--name` flag replaces the sticky note. Passed together with `--bg`, which starts a session straight in the background, it sets the session's display name instead of the auto-generated one:

```bash
claude --bg --name "flaky-test-fix" "investigate the flaky SettingsChangeDetector test"
```

The name is used in agent view, the screen opened with `claude agents` that lists all background sessions and is in research preview. It also appears after the short ID in the confirmation Claude Code prints, as in `backgrounded · 7c5dcf5d · flaky-test-fix`. The prompt remains the positional argument.